Dev, a junior advisor, hopes a tool will tell him which private fund to suggest to a client and what return to expect from it. The alts-brief skill in Anthropic's Claude for Financial Advisors plugin does neither. It does not recommend funds, forecast NAVs or IRRs, or simulate allocation changes. What it gives him is a set of flags on the client's existing alternative investments ("alts"): cash needed for capital calls, alts percentage vs. target, concentration, unfunded concentration, and stale as-of data. Every figure in the brief cites the platform it came from, so Dev can trace a number to its origin before the meeting. This matches the plugin's division of labor: Claude gathers, organizes, summarizes, compares and presents information, while the advisor exercises judgment, makes the recommendation and gives the advice.